# Worked Example: Speaker Above, Gallery Below in the Zoom Meeting SDK for Windows

An app using Custom UI mode in the Zoom Meeting SDK for Windows lays out its own video. This example follows the layout in the partner-built Zoom plugin from anthropics/knowledge-work-plugins, with one large speaker view and four participant tiles.

The large view is a `VideoRenderElement_ACTIVE` element, which tracks the current speaker automatically and needs no subscription to any user. Once made with `CreateVideoElement` and cast by `dynamic_cast` to `IActiveVideoRenderElement*`, it receives `SetPos(rect)`, `Show()` and `Start()`, and `Stop()` pauses it. Each tile is a `VideoRenderElement_NORMAL` element cast to `INormalVideoRenderElement*`. A tile shows one participant and must be bound with `Subscribe(userId)`, followed by `SetResolution()` (such as `VideoRenderResolution_360p`), `SetPos(rect)` and `Show()`.

Whenever the video container receives `onLayoutNotification(RECT wnd_client_rect)`, the app should recalculate every position and apply it again:

```cpp
void OnLayoutNotification(RECT clientRect) {
    int width = clientRect.right - clientRect.left;
    int height = clientRect.bottom - clientRect.top;

    // Active speaker: top 70%
    RECT activeRect = { 0, 0, width, (int)(height * 0.7) };
    pActiveElement->SetPos(activeRect);

    // Gallery: bottom 30%, evenly split horizontally
    int galleryTop = (int)(height * 0.7);
    int elemWidth = width / galleryCount;
    for (int i = 0; i < galleryCount; i++) {
        RECT r = { i * elemWidth, galleryTop, (i+1) * elemWidth, height };
        normalElements[i]->SetPos(r);
    }
}
```

Suppose the client area is 1200 wide and 800 high, with `galleryCount` equal to 4. The speaker takes the top 70%, `{ 0, 0, 1200, 560 }`. Each tile is 300 wide, so the first occupies `{ 0, 560, 300, 800 }` and the last `{ 900, 560, 1200, 800 }`. The speaker's rectangle starts at 0, 0 because element positions are relative to the container's client area rather than to the screen.